**Migration checklist, please: existing worker fleet on Anthropic's hosted Managed Agents service, target is our own self-hosted Claude Managed Agents server.**

The same workers can serve your server. Three tasks are involved:

1. **Repoint the poller.** Give the process that polls for work the values that the admin CLI, `cma-server-admin`, printed: `ANTHROPIC_BASE_URL`, `ANTHROPIC_ENVIRONMENT_ID`, and `ANTHROPIC_ENVIRONMENT_KEY`.
2. **Set up its shell.** Start that process with `histchars`, `HISTFILE`, and `INPUTRC` set, so that the `bash` tool runs commands as the agent wrote them.
3. **Apply the production changes.** Keep the environment key out of session containers, supply the work item's secret in a file named by `ANTHROPIC_WORK_SECRET_FILE`, and use a server address that containers can reach. Compare each session's image with the custom sandbox image requirements as well.